**The `tool_results` list pattern for parallel Claude tool calls**

`tool_results` is a list that gathers one `tool_result` block for each `tool_use` block in a Claude API response. It starts empty on every loop pass and fills as each tool runs. The assistant turn is appended to `messages` first, the list follows as one user message, and `client.messages.create` is called again. This Anthropic Python SDK loop uses `claude-opus-5-6`; `response` is the first reply, `tools` holds the definitions, and `run_tool` is your function for executing a tool.

```python
while response.stop_reason == "tool_use":
    tool_results = []
    for block in response.content:
        if block.type == "tool_use":
            result = run_tool(block.name, block.input)
            tool_results.append(
                {
                    "type": "tool_result",
                    "tool_use_id": block.id,
                    "content": json.dumps(result),
                }
            )

    messages.append({"role": "assistant", "content": response.content})
    messages.append({"role": "user", "content": tool_results})

    response = client.messages.create(
        model="claude-opus-5-6",
        max_tokens=1024,
        tools=tools,
        messages=messages,
    )
```